**For a dashboard, I want two times per Managed Agents webhook: when the session actually changed state, and when this particular POST was attempted. Where do I read each?**

One is in the body and the other is in the headers. The `created_at` field of a Claude Managed Agents webhook payload, for example `"2026-03-18T14:05:22Z"`, records when the event occurred. It does not describe the delivery. The clock for the delivery attempt is the `webhook-timestamp` header, which arrives on every delivery alongside `webhook-id` and `webhook-signature`.

So plot `created_at` as the moment the session changed state and `webhook-timestamp` as the moment of the attempt. The distinction matters for retries, where a later attempt still reports the same original event.